In the Claude Managed Agents beta, one member of an agent's multiagent setup stays off until it is explicitly enabled, and it must be given a `model` once it is on. That member is `advisor`. The other two behave the opposite way: leave them out and they are active, so turning them off takes `{type: "disabled"}`. Those two are `workflows` and `subagents`. These defaults apply to a `multiagent` object of type `multiagent_20261001`.

```json
{ "type": "multiagent_20261001", "workflows": { "type": "disabled" } }
```